Ben left a note to teammates near the top of his review rules file and forgot to close it. He also wrapped the pointer to the team's testing guide in a code fence so that it would look neat. Reviews no longer use the guide.

The guide is a skill that Claude Code's Code Review includes through an `@` line in the root `REVIEW.md`. That line must be outside code fences, and every HTML comment and every `<pre>`, `<script>`, `<style>`, or `<textarea>` block above it must be closed. Ben's repaired file reads:

```markdown
<!-- Maintained by the QA group -->

@.claude/skills/test-review/SKILL.md
```

The skill's folder name matters too: it can't contain spaces. A line with a space in its path stays as plain text, and the check run doesn't report it as a skipped include. Inclusion also requires reading `REVIEW.md` from a protected branch.